**How to get access to data through the Finance Toolkit plugin**

Finance Toolkit, a plugin in the Claude marketplace that supplies financial metrics to AI assistants, depends on one outside credential. These steps follow what its listing says about access.

**Obtain a Financial Modeling Prep API key.** An API key is a credential that identifies a user to a data service. Finance Toolkit requires one from Financial Modeling Prep in order to access 30+ years of financial data, and the listing directs users to jeroenbouma.com/fmp to get it.

**Add the plugin.** The marketplace page for Finance Toolkit carries an "Add to Claude" link, which opens in a new tab.

**Authenticate once.** Sign-in uses OAuth, a standard for authorizing one application to connect to another. According to the listing, this step happens a single time, and no key is stored on the server.

**Know what happens at a rate limit.** A rate limit is a cap that a service places on the number of requests it accepts. Finance Toolkit has a fallback for this case built in, and the fallback goes to Yahoo Finance.

**Treat macro data as a separate path.** Finance Toolkit also draws on macro databases from OECD and GMDB. The listing states that these are accessed independently.